Claude Models on Google Cloud (Google managed) and Microsoft Foundry (hosted on Anthropic) share one model list for interleaved thinking, which is Claude's reasoning between tool calls. Through the Messages API, the feature has available status on Claude Fable 5.2, 5.1 and 5; Claude Mythos 5.2, 5.1 and 5; Claude Opus 5.6, 5.5, 5, 4.8, 4.7 and 4.6; Claude Sonnet 5.6, 5.5, 5 and 4.6; and Claude Haiku 5.5. In the Messages API it is on by default as part of adaptive thinking.